**I denied `bitbucket.org` in Claude Code's sandbox settings, so everything Bitbucket is blocked now, yes? And do I need a second line for the version with a dot at the end?**

Not everything is blocked. In `sandbox.network.deniedDomains`, which blocks outbound traffic from sandboxed commands, `bitbucket.org` alone leaves `ssh.bitbucket.org`, Bitbucket Cloud's SSH host, unblocked. Blocking a domain and its subdomains takes the exact host plus a wildcard entry:

```json
{
  "sandbox": {
    "network": {
      "deniedDomains": ["bitbucket.org", "*.bitbucket.org"]
    }
  }
}
```

The trailing dot needs no extra line. That dot marks a fully qualified domain name, and an entry written as `example.com.` blocks the same connections as `example.com`.